# Worked example: a Claude Pro subscriber with two gifts

Priya pays for Claude Pro on the web. For her birthday, her brother sends her a Pro gift subscription and a colleague sends her a Max gift subscription. She wants to know what each one would do to her account.

**Can she claim both together?** She cannot. Multiple Claude gifts can't be redeemed at one time, and redemptions can't be stacked, so she has to pick which gift to redeem now.

**Option A: the Pro gift.** This gift matches the plan she already holds. Her Pro subscription would be extended by the duration of the gift.

**Option B: the Max gift.** Redeeming this one would have three effects:

- Her account would be upgraded to the Max plan for the gift's duration.
- Any unused time in her current Pro billing cycle would be added to her account as credit.
- Her Pro subscription would resume when the gift ends.

**What she does.** Priya chooses the Max gift. She opens her colleague's gift email, clicks "Redeem your gift," signs in to her existing Claude account, and confirms the redemption. Had she not owned an account, she could have created one at the sign-in step. She is now on Max for the gifted period, with the leftover Pro time recorded as account credit.

Both outcomes in this example depend on the fact that Priya's Pro subscription is a web subscription. The rules for an active subscription bought through the iOS App Store or Google Play Store are different.